Your own sandbox image for a self-hosted Claude Managed Agents server needs two executables in `/usr/local/bin` that run ahead of the worker. The one that clones a session's repositories is `/usr/local/bin/cma-with-repositories`. The one that directs tools to an egress gateway, where the server runs one, is `/usr/local/bin/cma-with-egress`. You don't write them yourself. Copy them from the release archive, where they are `with-repositories.sh` and `with-egress.sh` in `image-build/`, and mark both files executable.